To find the statistical sample size calculation for a protocol in progress, a user opens `02_sample_size_calculation.json`. The similar trials, FDA guidance and recommendations are in `01_clinical_research_summary.json`, protocol metadata is in `02_protocol_metadata.json`, and the intervention's info, status and initial context are in `intervention_metadata.json`. All four files sit in one folder, `waypoints/`, where every piece of analysis data is saved in JSON or markdown form. This is the waypoint-based design of the clinical-trial-protocol-skill, published in Anthropic's Life Sciences Marketplace for Claude Code.